**Q: Designing a model router for Claude Platform. At what granularity should it make its decision: per request, per conversation, something else?**

Per conversation. Different kinds of traffic can run different Claude models, so a router can send order-status chats to one model and code reviews to another, assigning the model when the conversation starts and keeping it to the end. Routing per request inside a conversation works poorly. The prompt cache, which lets later calls reuse an already processed prefix of the prompt, starts over when the model switches, and uncached input tokens add to time to first token. For many pairs of models, the switch also drops the earlier model's thinking. If difficulty varies within a conversation, change effort there instead of the model.